**Decision Guide: Resource or Tool Call for Getting a Document to the Model?**

Suppose you are building a Model Context Protocol (MCP) client, and users will ask an AI model about documents that your MCP server holds. The content can reach the model in two ways.

| | Separate tool calls | MCP resource |
|---|---|---|
| Who triggers access | The AI model makes a tool call | The client code reads the resource |
| Where the content sits | It is fetched after the prompt is sent | It is part of the initial context |
| Effect on the answer | The model accesses the data first | The model can respond about the data immediately |

**Choose a resource when the information can be included directly in the prompt.** That is what MCP resources are for: the server exposes information, and the client places it in the prompt instead of requiring tool calls to access it. This is the more efficient route for supplying context, and users get a smoother experience than when the model has to call tools for document contents.

**A user naming the document is a clear fit.** The CLI application in the Claude Academy course "Introduction to Model Context Protocol" shows the pattern. Typing "@" followed by a resource name brings up an autocomplete list of the available resources, and the user selects one using the arrow keys and space. The application adds that resource's content to the prompt and sends the whole thing to the AI model, with no further tool calls needed to obtain the content.